**Q: We're porting our Zoom Video SDK app from Windows to Linux. I figure we can keep using the Canvas API and let the SDK draw the video for us. Will that work?**

It won't. According to the Zoom plugin's guide in Anthropic's knowledge-work-plugins repository, the Linux Zoom Video SDK has no Canvas API, the built-in rendering through which the SDK draws to an HWND on Windows or an NSView on macOS. On Linux the only rendering option is the Raw Data Pipe, which delivers uncompressed YUV420 frames to your code. You render those frames manually with a framework of your choice: Qt, GTK, SDL2 or OpenGL. Plan for YUV-to-RGB conversion too, since the guide says it is required for most UIs.